**What AWS's Anthropic model cards list**

AWS's Anthropic model cards list the inference profile IDs for each Claude model on Amazon Bedrock (a routing prefix plus the base model ID) and the regions where each ID works. A card can also show regions where the base model ID works on its own. AWS adds prefixes over a model's life, so the cards can differ from Anthropic's table of Bedrock model IDs and prefixes.